A freelancer's bookkeeping helper adds up every consumption figure that comes down the agent's event feed, and its running total climbs far too quickly. The same widget is also supposed to turn red on failures, which it never does.

Two separate Claude Managed Agents events are involved. `session.usage` is a snapshot of the session's cumulative usage and tracked list cost. Since each snapshot is cumulative, the newest one should replace the displayed figure; summing successive snapshots counts the same consumption repeatedly.

Failures are reported by a different event. `session.error` signals that an error occurred during processing, so the red indicator needs its own handler for that type. Both events can be read in real time from the stream at `GET /v1/sessions/{id}/events/stream`, or from the paginated list at `GET /v1/sessions/{id}/events`, which returns immediately.